Monthly API credits for Claude Max, Ultra, and Team plans are available whether the subscription was bought on the web, on iOS, or on Android. The claim itself is made on claude.ai in a web browser. A payment method is not required: there is no need to add a card on Claude Platform either to claim the credits or to use them.